`defer_loading` gives a tool a conditional exemption from the Claude API's preserved-thinking check, which otherwise ties each replayed `thinking` block to the set of `tools` in the conversation that produced it (on Claude Mythos 5.2, Claude Sonnet 5.5 and other supporting models). The tool is ignored only while nothing has named it: no tool result, no tool-search result and no `tool_addition`. After any one of those three names the tool, the exemption ends and the tool is part of the comparison.